**The `updates` array on `platform_oauth_app_updated`**

`updates` is an optional array of objects on the `platform_oauth_app_updated` activity, which the Claude Compliance API feed (`GET /v1/compliance/activities`) returns when an OAuth app is updated. Each object has three members. `type` names the OAuth app field that changed, while `previous_value` and `current_value` are strings. The values in this sample entry are illustrative:

```json
{
  "type": "name",
  "previous_value": "Old name",
  "current_value": "New name"
}
```